Having the customer's OAuth access token on a request is not proof that the request is tied to that customer. Under Linked billing, in the Claude Platform OAuth beta, some clients attach an API key next to the token when `ANTHROPIC_API_KEY` is present. The Claude API then goes by the key, which leaves the request without its one-customer limit. A developer who instead sees such a double-credential request turned away may be calling the one place where refusal is possible, the Models endpoints.